A store cannot always supply every figure, and the merchant agent in anthropics/commerce-agents has a defined way to represent the gap. In its snapshots and series, such a figure takes the value `None` and carries a `note`. Those two kinds of data are defined together with the back-office agent's other types: `StagedChange`, `DataLimitation`, `MerchantSessionContext`, `MerchantSessionState`, listings, campaigns, drafts, alerts, issues and pricing context. The module holding all of them is `types.py` in the `merchant_agent` package.